**What survives a multiagent update in Claude Managed Agents (beta)**

Settings left out of an update stay as they were, but two things are overwritten whole: a `predefined_agents` list that is sent, and an object sent with a different `type` than the stored one, whose omitted keys fall to their defaults. Apart from the need for `type` on every object sent and `model` on an enabled `advisor`, validation looks at the combined outcome. This level-by-level merge happens when both the stored and the new `multiagent` values have type `multiagent_20261001`. Here the new list replaces the old one:

```json
{
  "multiagent": {
    "type": "multiagent_20261001",
    "subagents": {"type": "enabled", "predefined_agents": ["<agent-id>"]}
  }
}
```